**Why Claude cannot assume what a click did**

Did the click open a menu, or did it load a new page? To judge whether a step worked and to choose a sensible next step, Claude has to know the answer, and performing the action does not supply it. The same holds for typed text: the screen is different afterward, and Claude has no built-in knowledge of how. This blindness applies whenever Claude operates an interface through computer tools, so it must be able to see the outcome of its clicks and typing.